`hubspot-fields.md` is a reference file belonging to the `crm-autopilot` skill in Anthropic's Small Business plugin. It sits at `small-business/skills/crm-autopilot/reference/hubspot-fields.md` in the GitHub repository anthropics/knowledge-work-plugins. The file lists the specific HubSpot objects, properties and activity types that the skill reads from and writes to, covering contacts, deals and activities. Its list also sets a boundary: only the fields it names are in scope for the skill, and everything else in HubSpot is left untouched.